All of a sailing-school booking assistant's workspaces were switched away from the school's Google Cloud bucket an hour ago. The developer wants direct proof that nothing is still being written there before reporting the move as done.

For customer-owned storage, the Enterprise Frontier Safeguards (EFS, in beta) option that keeps Sealed Safety Data in your own bucket, the check is to generate traffic and watch the bucket. Send test requests with no sensitive data from each workspace. Then list `slab/` with `--recursive --long`, substituting your own bucket name and Anthropic organization ID:

```bash
gcloud storage ls --recursive --long gs://acme-claude-retention/8a3f2c1e-5b7d-4e9a-a1c6-2f4e8d0b7c35/safeguards-data/slab/
```

Repeat the requests and the listing until no new objects arrive. The **Draining** status is no shortcut, because it can show early and has no end date. Leave Anthropic's access in place afterward: remove it only when the Anthropic account team confirms that Anthropic has stopped using the bucket.